**Testing a SubagentStop hook**

*New to the Claude Agent SDK here! I wrote a little callback that's supposed to print when a subagent completes, but I have no idea how to check that it works. What's a simple test?*

Register the callback under the `SubagentStop` event, then give the agent a prompt that asks it to delegate a small task to a subagent. Listing the files in the current directory works well. Your callback runs at the point when the subagent finishes. A Python version to try:

```python
async def subagent_tracker(input_data, tool_use_id, context):
    print(f"[SUBAGENT] Completed: {input_data['agent_id']}")
    print(f"  Transcript: {input_data['agent_transcript_path']}")
    return {}


options = ClaudeAgentOptions(
    hooks={"SubagentStop": [HookMatcher(hooks=[subagent_tracker])]}
)
```

Seeing `[SUBAGENT] Completed:` with the subagent's ID, followed by its transcript path, confirms that the hook fired. The same test applies to the TypeScript SDK.